An organization that creates apps with Claude may want each one placed behind its identity provider (IdP), the system that handles sign-in for its people. Vercel's Claude Marketplace listing says this gating happens automatically for every app, and it groups the capability under governing and securing apps created with Claude. The feature responsible is Vercel Passport.